A real-estate company has run a listing-description generator on Claude Platform for a year. This month it connects an encryption key from its own cloud, and a developer updates the internal architecture notes to say that everything Claude has ever stored for the project is now under that key.

The note is wrong about timing. Customer-managed encryption keys (CMEK) let Anthropic encrypt certain data at rest with a key the customer creates in AWS KMS, Google Cloud KMS, or Azure Key Vault, but protection only looks forward. The key protects data written after it takes effect, and anything written earlier is outside its protection. The notes should draw the line at the moment the key took effect. For the company's next project, having the key in effect before any data is written avoids leaving an earlier batch uncovered.